**The `version-bump` GitHub Action**

`version-bump` is a GitHub Action in anthropics/financial-services that runs on pull requests. It enforces the rule that a plugin's `version` ends up exactly one patch ahead of `main`, serving as a backstop to the repository's `pre-commit` hook, which applies the same rule. The hook can be skipped for a single commit:

```
git commit --no-verify
```

The bump logic lives in `scripts/version_bump.py`.